**`Marketplace directory not found at path: <path>`**

Claude Code shows this message when the marketplace's own directory is missing, as opposed to the folder of a single plugin inside it. A marketplace is a catalog that Claude Code installs plugins from. For one you added from a local path, the message means that directory moved or was deleted. Restore the directory, or remove the marketplace and add it again from its new location.